**Does Claude's network-level account blocking only work in the browser? Our developers mostly use API keys, and plenty of staff use the desktop app.**

It goes well beyond the browser. Tenant Restrictions, the feature for Enterprise plans and Console organizations that limits a corporate network to approved Claude organizations, supports four authentication methods:

- Web access at claude.ai
- Desktop / app access
- API key authentication
- OAuth token authentication

Your developers' API key requests and your staff's desktop app sessions therefore fall under the same allowlist as people using claude.ai in a browser, and so do OAuth tokens. The allowlist reaches Anthropic through the `anthropic-allowed-org-ids` header that your network proxy injects into requests to Claude.